Tomasz maintains an open-source library whose README has collected dozens of links over several years. Some probably lead nowhere now, others may never get clicked, and he can't tell which is which without checking each one by hand.

The link-hygiene skill in the Linkly plugin for Claude is built for this job. It audits, shortens and tracks the links in a document, README or campaign. Using Linkly analytics, it finds dead or underperforming links and checks click performance, so Tomasz can see which links need attention. It can also bulk-shorten links with consistent UTM tags, so every shortened link in the file is tagged the same way.

Tomasz gets the skill by adding the Linkly plugin from the Claude marketplace; the plugin is powered by the official Linkly MCP connector.